Suggesting the right sources checklist depends on what kind of investigation is being opened. Expense fraud, procurement irregularities and embezzlement fall under financial misconduct; harassment, discrimination and retaliation under HR; COI (conflict of interest), undisclosed relationships and governance failures under executive misconduct; and retaliation for protected activity under whistleblower, with "Other" for the rest. These are the types used at intake by the internal-investigation skill in the employment-legal plugin of Anthropic's claude-for-legal GitHub repository.